Ten minutes is the read timeout that Git requests to a self-hosted Claude Managed Agents server require, and those requests are identified by paths matching `^/cma-[a-z]+/git/`. Other traffic falls under a 2-minute default. For size, bodies as large as 32 MiB have to get through, and deployments that use the Files API raise the limits for uploads beyond that. On Kubernetes, you configure these values on the TLS-terminating ingress or load balancer that sits ahead of the `cma-server` Service.